**I switched our Ruby app to a service account key that's scoped to the whole organization. I figured the key alone identifies everything the Claude API needs. Is there anything else to send?**

Yes, the workspace ID. When the API key you use with the Anthropic Ruby SDK is a personal or service account key scoped to the organization, you have to set the workspace ID in a request header named `anthropic-workspace-id`.

The condition has two parts: the key is a personal or service account key, and its scope is the organization. Your key meets both, so include `anthropic-workspace-id` on your requests. The same applies to a teammate calling the API from Ruby with an organization-scoped personal key.